A ticket lands on the board of a team that sells a fitness coaching app: find out how many weeks of encrypted Claude traffic their cloud bucket holds at any time. The app calls Claude Platform.

The workspace uses Enterprise Frontier Safeguards (EFS), a beta offering that requires customer-owned storage, meaning a bucket in the team's own cloud account, for Sealed Safety Data. That term covers prompts, responses, and model reasoning, encrypted in Anthropic's format.

On Claude Platform, Sealed Safety Data remains in the bucket for a retention period of up to 28 days after the request is sent, so the working answer is up to four weeks of requests. The ticket should note the extra time at the end. In Amazon S3, old versions and some objects stay longer. In Google Cloud Storage, permanent removal comes at least a day after deletion.